# Worked example: an overnight Claude Science job on a Linux lab machine

A researcher connects a Linux lab machine to Claude Science with the **Add compute** command, which uses remote control. Code on such a machine runs in a sandbox that restricts the files and sites it can reach. Her job needs more than the sandbox permits, so she considers turning it off.

She weighs the risk first. Unsandboxed code can do anything she can on that machine, including deleting files and sending her passwords and data to anyone, and in **Auto** mode Claude can run code without asking her. On Team and Enterprise plans an Owner can block the option. These steps don't apply to SSH connections.

Her machine is connected in the background, so she stops the connection with the first command (otherwise Ctrl+C in its terminal disconnects it), updates, and reconnects:

```bash
~/.local/bin/claude remote-control --only-plugins claude-science --stop
~/.local/bin/claude update
~/.local/bin/claude remote-control --only-plugins claude-science --dangerously-skip-sandbox
```

She accepts the warning, signs in with the same Claude account, and answers the questions. Because she plans to check progress later, she says yes when setup on Linux asks to keep it running. She then starts a new chat, connects the machine from **Add compute**, and launches the job.

That evening she opens the same chat in the Claude mobile app, confirms it's her when the app asks, and asks Claude how the job is going. This works because the machine stayed connected. Had she used SSH, her own computer would have needed to stay awake with the Claude desktop app open.

Afterward she repeats the steps without `--dangerously-skip-sandbox` to restore the sandbox, knowing that code already started may keep running.